**We dumped entries from both Claude rate limit endpoints into one log file. How do I tell them apart now and pair them up?**

Check the top-level `type`. In the Rate Limits API, organization entries have `"type": "rate_limit"` and an `id`. Workspace entries have `"type": "workspace_rate_limit"` and, in place of `id`, carry `workspace_id` and `rate_limit_id`. These are the identifying fields from example responses:

```json
{ "id": "rlt_01NwFawrTvAijwqn8AjKVBPS", "type": "rate_limit" }
```

```json
{
  "workspace_id": "wrkspc_01JwQvzr7rXLA5AGx3HKfFUJ",
  "rate_limit_id": "rlt_01NwFawrTvAijwqn8AjKVBPS",
  "type": "workspace_rate_limit"
}
```

The workspace entry's `rate_limit_id` equals the `id` of the matching organization entry in those examples, and the two have identical `group` objects and `models` lists (`claude-opus-5-5` and `claude-opus-5-6`). If the log spans several organizations, match groups on `group.id`, because the entry's own `id` differs for each organization.